A conference speaker finished a rehearsal in which an autonomous agent built half an app, and he wants a clean slate before the next try. With Anthropic's archived riv2025-long-horizon-coding-agent-demo, the command that wipes agent state and starts fresh is:

```bash
make reset
```

It does five things:

- It deletes the `agent-runtime` branch, where the agent commits its work, both locally and remotely.
- It closes all open issues labeled `agent-building`.
- It deletes the SSM parameters `/claude-code/current-issue`, `/claude-code/session-id` and `/claude-code/infra/deploy-state`.
- It empties the S3 screenshots and previews buckets.
- It invalidates the CloudFront caches.

Because the branch is removed in both places and the buckets are emptied, the rehearsal's commits, screenshots and preview files go with them. After the reset, `make launch` starts a new session.